All login routes in a plant-care reminder app live under `/session/`. Its developer wants to let people enter with a Claude account and worries that she must break her naming scheme, because Anthropic's sample markup links to `/auth/claude`.

She doesn't have to. In the sample for the Claude Platform OAuth sign-in button, `/auth/claude` is only the sample value of the `href`. It stands for the route on the developer's own back end that starts the sign-in, so she substitutes hers:

```html
<a class="claude-button" href="/session/claude">
  <!-- the Claude logo <svg> from the sample goes here -->
  Sign in with Claude
</a>
```

Her back end has to serve `/session/claude` and start the sign-in there, and the page needs the Claude button CSS. Claude Platform OAuth is a Beta Service that might not be suitable for production use, and its endpoints, parameters and behavior can change.